**Comparing notes with another member**

Asking a colleague who can attest whether the claude.ai Security posture page shows them the same message helps separate two causes: a loading failure for one user, and a stored comment that the page cannot load for anyone. The check belongs to the stage where reloading has not helped. At that stage the Anthropic account team is the party to contact, and the attestation should remain uncleared. These steps apply to a persistent "comment that couldn't be loaded" message.